**If I copy my design system folder over by hand, do I get exactly what I had in Claude Desktop on the old machine?**

Not necessarily. A Claude Desktop on third-party (3P) export doesn't move design systems that you added on the computer, so copying their folders and adding them again on the new device is the right step. The catch is that the folders don't hold the changes that Claude made to a design system after you added it. If Claude changed one of yours, the folder you add again won't include those changes. An administrator's copy of your data, the other way to move devices, lists design systems that you added among what it moves.